**The code exchange of a repeat sign-in can cut off older tokens**

The code exchange of a new sign-in is the point at which a person's earlier refresh token stops working in signing in with Claude, a Beta Service. The earlier access token follows within a few minutes. This effect applies when both the old and the new sign-in have `offline_access` and nothing but sign-in scopes (`openid`, `email`, `profile`, `offline_access`). Tokens held on another device are included.